**Worked Example: A Dispatch Table That Ignores State**

Consider a hypothetical network daemon examined under the Early Reachability Audit, stage 2 of the attack-surface-analysis skill in Anthropic's Claude Security plugin. The audit looks for code reachable before authentication, victim interaction or a required protocol transition.

The daemon has no state enum, only a few flags set in different functions. The audit recovers the state machine from code, not documentation, so it records those variables and their write sites, the dispatch structure, the guards, and which handlers run in which states. It does not tidy them into an invented automaton.

The dispatch table registers handlers for all states and leaves state checking to each handler. That is one of the patterns the audit checks. The others are cryptographic parsing of certificate chains, tickets or signatures before identity is established; resumption and fast-path machinery running application-adjacent code before full authentication; unauthenticated control or diagnostic messages multiplexed into an authenticated channel; error paths that format, reflect or log attacker input pre-authentication; and session objects allocated and mutated for unauthenticated peers.

One handler has no guard. Its absence cannot show that the message is allowed early, since required ordering, the earliest state in which the protocol permits processing, is never taken from the guards under test. A comment says the message follows key exchange, so the requirement is recorded with that declared intent. A second message type has neither a written definition nor declared intent and is marked unconstrained.

The unguarded handler's item then lists the entry point, the trace, the boundaries it is early against, the configuration required (or none), and its reachable lines of code. The counting unit is named once, the project's own code is counted, large third-party or standard-library closures are named separately, and code outside the target goes uncounted.